# How to move a Claude API integration to a different model

Changing the model in a Claude API application touches every feature whose support or behavior is defined per model. Work through these steps for the target model before sending production traffic to it.

1. **Look up the thinking configuration.** Thinking is configured differently from one Claude model to the next. If the application runs without thinking today, query the Models API to confirm that the target model can do the same. If the interface shows progress updates, confirm that the target model writes them, since that varies by model. Thinking display options carry their own beta headers and streaming behavior, so review those as well.

2. **Review the adaptive thinking setup.** Adaptive thinking is used together with effort levels. The Adaptive Thinking page on platform.claude.com gives the setup and usage examples for Claude Opus 5.6.

3. **List every place the code edits history.** Preserved thinking runs prefix checks on edits to earlier turns of a conversation. The model determines both which edits get checked and what a failed check does. There are two outcomes, and the code should handle each.

4. **Recheck fast mode.** It has its own supported-model list, and the need for a beta header depends on the model. Confirm platform availability, access, pricing and rate limits, along with what fast mode can't be combined with, how it interacts with prompt caching, and its documented fallback pattern.

5. **Recheck task budgets.** A task budget is one the model sees and paces itself to. The feature needs a beta header, and the target model has to be on its supported list. Reread what it counts and what follows when it runs out.